**Limits of the Sentry triage agent**

The agent in the Sentry triage quickstart (`managed-agents/sentry` in anthropics/claude-quickstarts), a scheduled Claude Managed Agent, treats all Sentry content as untrusted data. The same goes for the output of Seer, which it consults for root-cause analysis and remediation guidance. Its work ends at a report: it does not resolve issues, modify code, run Autofix or open pull requests.